An MCP server whose elicitation requests (on-demand requests for user input) were written before string, number and enum fields could carry defaults did not need to be rewritten. Those older requests keep working unchanged, since the `default` field is optional and can simply be absent. This full backward compatibility, with no breaking changes, was a stated property of SEP-1034, the Model Context Protocol proposal from 2025-07-22 that extended default values to all primitive schema types. Because that Final proposal does not reflect later protocol changes, the current specification is the place to confirm requirements.